**Our Claude API telemetry destination is disabled and nobody on the team admits touching it. How do I tell whether a person or the system did it?**

Check `state.reason`. When a Claude API telemetry destination (an OpenTelemetry endpoint registered for the organization) is disabled, this read-only field says whether a caller or the API disabled it and, when the API did, why.

Its `type` is one of `caller`, `sustained_failure`, `invalid_address` or `redirect`. The value `caller` means that an update set `state` to `disabled`, so the change came from a request:

```json
{
  "state": {
    "type": "disabled",
    "reason": { "type": "caller" }
  }
}
```

The other three values, `sustained_failure`, `invalid_address` and `redirect`, mean that the API disabled the destination itself because of how deliveries to it went.